**Q: My manager wants us to build "AI Fluency" for our work with Claude. Does that just mean learning the interface?**

It means more than that. AI Fluency is the ability to collaborate effectively with AI tools such as Claude. Knowing which buttons to click is only part of it, because fluency also involves developing the judgment to use AI well across different situations. It rests on four core competencies, named Delegation, Description, Discernment and Diligence. Anthropic offers a free AI Fluency course that explores all four in depth, with practical exercises and real-world applications.